**Q: Upgrading to `anthropic` 1.x. What replaces `BetaBase64PDFBlockParam` and `READ_MAX_BYTES`? Any similar renames?**

In the `anthropic` Python SDK 1.x, `BetaBase64PDFBlockParam` becomes `BetaRequestDocumentBlockParam`, and `READ_MAX_BYTES` becomes `DEFAULT_MAX_FILE_BYTES`. Three more names need attention: `Transport`, `AsyncTransport` and `ProxiesTypes` are replaced by names from `httpx2`, the maintained `httpx` fork that 1.x uses as its HTTP layer.

All of these are breaking changes from 0.x, so update imports and every use of the old names. If the transport edits leave your code importing `httpx2` directly, declare `httpx2>=2.0` as a dependency. Running `pyright` or `mypy` with 1.x installed is a good cross-check for leftovers.